Six tools with the prefix `foldseek_` are available to Claude through one marketplace plugin: `foldseek_search`, `foldseek_search_afdb`, `foldseek_search_esmatlas`, `foldseek_search_all`, `foldseek_to_3di` and `foldseek_afdb_status`. A seventh related name, `afdb_structure`, completes the group named for Foldseek or AFDB. The plugin offering them is mgdb, the metagenomic database, which can search for distant protein relatives by sequence or structure.